**Where do my prompt, tools and runtime needs go when I migrate?**

Network access and runtimes come first when an agent built on the Messages API or the Claude Agent SDK moves to Claude Managed Agents (beta): you create an environment that has what the agent requires. The system prompt and the choice of tools come next, ported into an agent definition. Hold production traffic back until the last step is done, which is trying the migrated flow in a test session.